**Q: Can I switch a Claude Tag Bundle credential from Basic auth to a JWT flow with an update? Also, does `auth` merge with what's stored or overwrite it?**

You can't switch types that way. In the Claude API's beta Update Bundle Credential request, the `type` inside `auth` must match the credential's existing type.

Merging depends on that type. For `bearer` and `basic`, the `auth` object you send replaces the whole stored object, so send it complete. For `gcp_service_account_key` and `oauth2_jwt_bearer`, a field left out is unchanged. Even with those two types, changing another `auth` field requires the secret in the same request: `key` for the Google Cloud type and `private_key` for the JWT type.